When a job consists of looking at windows, moving a pointer and pressing keys, it needs a tool that works at the level of the desktop. Set up isolation first, because a sandboxed computing environment is a requirement. Typical choices are a minimally privileged container or a virtual machine dedicated to the task. Inside that sandbox your own code takes the screenshots and carries out the input events that Claude requests. The Claude API calls this client-side capability computer use.